# True or false: six statements about `ant apply`

Test yourself on the `ant` CLI command (2.18.0 or later) that syncs Claude Managed Agents resources from repository files and records their IDs in `claude-lock.json`.

**1. In a directory walk, `config/staging-environment.yaml` is recognized by its name.**
False. The filename must be or begin with `agent`, `environment`, `memory_store` or `deployment`. `environment_staging.yaml` would qualify.

**2. Names are the only signal.**
False. A top-level `type:` key counts, as does sitting directly in `agents/`, `environments/`, `memory_stores/`, `vaults/` or `deployments/`. So does being a directory that contains a `SKILL.md`.

**3. `config/vault.yaml` is a vault because of what it is called.**
False. A filename never makes a vault, and outside `vaults/` the file needs `type: vault`.

**4. A vault file can carry the vault's credentials.**
False. The file creates and renames the container only. Credentials go in through `ant beta:vaults:credentials create` or an SDK, and `ant apply` never reads or diffs them. Uploaded files and sessions are also unmanaged.

**5. A deployment file refers to its agent by path but to its vaults by ID.**
True. It uses `agent: ../agents/summarizer.md` and `environment_id: ../environments/cloud.yaml`, while `vault_ids` accepts only `vlt_...` IDs. Apply the vault, then copy its ID from `claude-lock.json`.

**6. CI should apply on every pull request.**
False. Pull requests get `ant apply --dry-run agents environments`. The command `ant apply --yes agents environments` runs only on a push to the default branch, where the merge is the approval, and `claude-lock.json` is committed afterwards. Both run from the directory holding the lock file and list the project's resource directories rather than `.`.